Priya maintains a logistics company's internal tooling and keeps hitting the same wall: the material she wants Claude to read at once is larger than a single request can hold, so she has to cut it into pieces. She wants to know whether that ceiling has moved.

It moved on August 12, 2025. On that date Anthropic announced that Claude Sonnet 4 supported up to 1 million tokens of context on the Anthropic API. Context here means the amount of text, measured in tokens, that the model can take in for one request. Anthropic described the new limit as a 5x increase over Claude Sonnet 4's previous context window. For Priya, the practical change is that material she used to split across several calls may fit into one, up to the 1 million token limit.